**Plugin sources** is the Claude for Government setting that controls which marketplaces members can install Claude Code plugins from. It has three values:

- **None**, the default
- **Approved sources only**, used with an **Approved plugin sources** list
- **Any source**, used with a **Blocked plugin sources** list

It sits in the Claude Code category of the **Config** page, which during Claude Code's early access appears once the agency has access.